A reviewer who has to re-read an entire clinical note to verify one extracted value has lost the point of the extraction. For that reason Rule 5 of Anthropic's clinical-note-extract skill (anthropics/healthcare on GitHub) is to cite every value, attaching the verbatim span of the note that supports it. Correct-looking values that lack such a span appear in the skill's `failure-modes.md` as failure mode 8, uncitable values.